**After my loop body returns, what decides whether Claude's tool runner keeps going or stops?**

Two checks decide it, and the first is whether your code modified the message history. The tool runner, a beta feature of Claude's SDKs that automates the tool-calling loop, handles the outcomes like this:

- **History untouched, message has tool calls:** the runner appends the assistant message and the tool results, then continues.
- **History untouched, no tool calls:** the loop exits.
- **History modified:** the runner skips its automatic append and uses your state unchanged.

In the third case nothing from that turn is added for you. If the assistant message and tool results belong in the conversation, your loop body has to put them there.